**Two kinds of tools in a recorded request**

A recorded Claude API Messages request might declare both an app-defined tool and web search. Resending it leaves the app-defined tool idle, as its output is stored in the recording. Web search is a server-side tool, like code execution and MCP connectors, and executes anew on the API side whenever the model calls it. To block all calls while testing preserved thinking (thinking blocks bound to their conversation, as on Claude Haiku 5.5), the Python probe `drop_block_probe.py` applies `tool_choice` `none` wherever tools are declared.